**Reading a page twice without breaking earlier tags**

A second `read_page` on a tab that hasn't navigated should leave `button "Search"` tagged `[ref_4]` if that was its tag the first time. Claude may still be holding the earlier number, and reassigning it invalidates that handle without any visible signal. The handle has meaning only in the tab where it was issued, and it expires when that tab navigates or when its DOM changes materially. In the browser use tool (`browser_toolset_20260801`) these tab-scoped handles are called element references.